**Case comparison: two teams, two context problems on Claude Platform**

Each user message and assistant response accumulates in a Claude model's context window. Two teams hit trouble with that growth for different reasons and chose different features.

*The tutoring team.* Their chat product keeps a single conversation per student, and these conversations approach the window limit week after week. This recurring pressure is the case for server-side compaction. The Claude API summarizes the earlier part of the conversation automatically, on the server, and the lesson continues beyond the point where the window would have filled. Before adopting it, the team confirmed two conditions. The feature is in beta, and the model has to be Claude 4.6 or later, or Claude Mythos Preview.

*The analysis team.* Their assistant uses thinking on a model that keeps previous thinking blocks, so reasoning from finished turns remains in context. They wanted control over that one kind of content. Narrower needs like this belong to context editing, and its thinking block clearing strategy manages thinking blocks from earlier turns.

| | Tutoring team | Analysis team |
|---|---|---|
| Problem | Conversations regularly near the limit | Earlier thinking blocks stay in context |
| Feature | Server-side compaction (beta) | Context editing |
| Mechanism | Automatic summary of earlier conversation | Thinking block clearing |

A third team, running an agent whose old tool output piles up, would look at the other context editing strategy, tool result clearing.